A meal-planning app has Claude write a year of weekly menus, which takes three requests to finish. The developer appends a fresh assistant entry to the history after every pause, and even adds an empty one when nothing was finished.

Resumable Messages, the Claude API beta enabled with the `resumption-2026-10-08` header, treats all those requests as a single assistant turn, continued with a resumption token. The paused response's `content` goes into one `assistant` message at the end of `messages`. After a later pause, the app adds the new blocks to that same message instead of creating another one.

Sometimes no block of the paused turn is complete, for example when the first response stops inside its first block. In that case the app leaves `messages` as it is and resends the request with the token in `resumption.token`.